`h323_device` is the prefix of the Zoom granular OAuth scopes for H.323/SIP device endpoints. The scopes reference in the Zoom plugin for Claude lists four of them, and every one ends in `:admin`, with no unsuffixed or `:master` form given:

```
h323_device:write:device:admin        create a H.323/SIP device
h323_device:update:device:admin       update a H.323/SIP device
h323_device:delete:device:admin       delete a H.323/SIP device
h323_device:read:list_devices:admin   list all H.323/SIP devices
```